**One feature, two beta values**

Sending Claude a message that uses a tunneled Model Context Protocol (MCP) server and calling the Tunnels API are different operations on Claude Platform, and each has its own beta. For the message, the `anthropic-beta` header follows the standard MCP connector format, for instance:

```
anthropic-beta: mcp-client-2025-11-20
```

Despite its name, the tunnels beta is not the one that such a Messages API request uses. It belongs to the Tunnels API and is called `mcp-tunnels-2026-06-22`. MCP tunnels are in research preview.